While debugging a document-processing agent, Lin wants her logs to show which skills were listed for a run and whether earlier tool uses were cleared from the conversation. So far she has saved only the reply text.

Two objects in a Claude Messages API response (`POST /v1/messages`) are worth logging. In the beta API reference's example, `container` has an `id`, an `expires_at` timestamp and a `skills` list. `context_management` has an `applied_edits` list, whose entries carry a `type` and counts of what was cleared.

```json
"container": {
  "id": "container_011CpZohnwH4vuy7gazohgSP",
  "expires_at": "2019-12-27T18:11:19.117Z",
  "skills": [{"skill_id": "pdf", "type": "anthropic", "version": "latest"}]
},
"context_management": {
  "applied_edits": [{
    "cleared_input_tokens": 0,
    "cleared_tool_uses": 0,
    "type": "clear_tool_uses_20250919"
  }]
}
```

Lin reads `container.skills` for each skill's `skill_id`, `type` and `version`. For an edit of type `clear_tool_uses_20250919`, she records `cleared_input_tokens` and `cleared_tool_uses`.